**My STS token is rejected by the Claude API. What should I check first on the AWS side?**

*`GetWebIdentityToken` works fine and hands me a token, but the Workload Identity Federation exchange fails. I typed the issuer URL in by hand, and it looks close enough.*

Close enough won't pass. The most frequent AWS-side reason for a failed exchange is a mismatch on `iss`, the token's issuer claim. The `issuer_url` of the federation issuer that you registered with Anthropic has to be exactly the same as your AWS account's STS issuer URL.

That URL is unique to each AWS account and has the form `https://<uuid>.tokens.sts.global.api.aws`. Copy it from the **Get Token Issuer URL** field under **IAM > Account settings** and compare it character by character with the registered value. The Claude Console's authentication history page shows the deny reason.